Deleting a widget in the Claude app for Android removes its artifact and its copies on other devices, yet the requests it previously sent to Claude aren't erased with it. Safety checks on the widget's outgoing content fall in the same group. How long these are kept is set by Anthropic's data retention practices, which continue to cover requests from Claude-made home screen widgets (beta on Pro, Max, and Ultra) after deletion.